**Q: Why does my MCP server generate links with our internal hostname once it's behind a Claude Enterprise MCP tunnel? It computes its own base URL from the incoming request.**

The request doesn't give it the public name. Over the tunnel, `Host` holds the host and port of the route's internal URL, such as `docs-mcp.example.corp:8080`. Forwarding headers can't fill the gap: the tunnel's proxy removes `Forwarded`, `X-Forwarded-*`, `X-Real-IP` and similar headers, and adds no forwarding headers itself. A server that derives its public URL from either source therefore needs the value given to it directly. Set the tunnel hostname in the MCP server's own configuration. For a research preview tunnel, this applies on release 3.0.0 or later.